Why did a run configured for 8:00 PM execute at a slightly different time? Claude Managed Agents scheduled deployments, the beta feature that starts sessions on a cron schedule, do not run at exactly the configured moment. To distribute load, execution is offset by as much as 15 percent of the gap between runs, with 5 seconds as the floor and 9 minutes as the ceiling. This deliberate offset is called jitter.